**Q: I keep hearing that the earnings-analysis skill in Anthropic's financial-services repo is strict about dates. Which ones does it actually check before pulling out metrics?**

A mandatory verification sits between Step 2, where materials are gathered, and Step 3, where key metrics are extracted. Its date checklist has five items. Today's date is written down. The earnings release date must be within 3 months of today. The earnings call transcript date must match the release date ±1 day. The 10-Q or 10-K filing must be for the same quarter as the release. Finally, all materials must show the same quarter; the workflow's example is that they all say "Q3 2024" rather than a mix of quarters. Claude moves on to Step 3 only after verifying all of these.